The listing for Claude Code Setup in the claude.com marketplace gives two examples of how the plugin tailors its Claude Code automation suggestions to a tech stack. For React projects, it recommends Playwright MCP. When it detects authentication code, it recommends security-reviewer subagents. MCP servers and subagents are two of the five categories of automation that the plugin covers.